**My PDF Skill's `SKILL.md` is turning into a novel, with a whole form-filling walkthrough and a long API rundown. Where else can that material go?**

Move it into additional Markdown files inside the Agent Skill's directory. Files like these carry specialized guidance and workflows beyond the main instructions:

```text
pdf-processing/
  SKILL.md       (main instructions)
  FORMS.md       (form-filling guide)
  REFERENCE.md   (detailed API reference)
```

Both extra files count as instructions, the Skill content type suited to flexible guidance (code is the one for reliability, and resources are for factual lookup). Reference them from `SKILL.md`, because Claude opens bundled files only when they are referenced. The form walkthrough then enters the context window when Claude reads `FORMS.md`, instead of arriving every time the Skill triggers.